**Q: I keep seeing "Summ" on the Claude marketplace. What is it, exactly?**

Summ is a crypto tax service. According to its listing on the Claude marketplace, it takes transaction history from exchanges, wallets and blockchains and turns it into accountant-ready crypto tax reports. What you find on the marketplace is a connector for that service: it links your Summ account to your AI assistant, so you can review crypto transactions, resolve reconciliation issues and check tax reports in plain language. Summ is the service that builds the reports from your history, and the connector is how an assistant reaches the data in your account.